The compaction threshold is the token count above which SDK-based context compaction (`compaction_control` in the Claude Agent Python SDK) summarizes the conversation and clears the history. For workflows with clear per-item boundaries, the November 24, 2025 Claude Cookbook tutorial recommends starting with an aggressive threshold of 5k-10k tokens. Tasks that require extensive historical context call for higher thresholds. The value is a starting point to adjust later, and it applies to the SDK-based feature; server-side compaction is what the tutorial recommends for Opus 4.6.